To list all videos in the Zoom Video Management API, rather than those of one channel or one playlist, an integration sends GET to `/video_management/videos` under the base URL `https://api.zoom.us/v2`. GET is the only method shown for that path in the endpoint inventory of the partner-built Zoom plugin for Claude, which gives the operation ID as `ListAllVideos`.